**Existing sessions and registry cleanup after upgrading self-hosted Claude Managed Agents**

Some sessions that already exist when you upgrade self-hosted Claude Managed Agents on Kubernetes continue to use the image from the earlier release. For that reason, don't remove the old sandbox image from your registry as part of the upgrade. Add the new images alongside it: extract the new archive, build and push from there, and use the new release number as the tag.